A legal operations manager, Aisha, opens two engagement files created by people in different roles and asks why their first lines might not match. The explanation is in the `matter.md` template of the matter-workspace skill, part of the regulatory-legal plugin in Anthropic's claude-for-legal repository. Each client engagement, or matter, gets a `matter.md` file, and the template begins with a work-product header that differs by role. The header follows `## Outputs` in the plugin config, and the template points to `## Who's using this` in the practice-level CLAUDE.md for the role. After the header come a title and four fields:

```markdown
# Matter: [Client] — [short description]

**Slug:** [slug]
**Opened:** [YYYY-MM-DD]
**Status:** active
**Confidentiality:** [standard / heightened / clean-team]
```

The slug is the matter's short name, and confidentiality takes one of three levels: standard, heightened or clean-team.